**`"id"` left out of a `pause_turn` continuation**

`"id"` inside the `container` parameter is the key that keeps a resumed Claude Messages API request in the container where an Agent Skill was already working. A `pause_turn` stop reason means that the API paused a long-running Skill operation. If the continuing request omits the container ID, it executes in a new container, and the files that the Skill produced earlier in the turn are lost. The Python fragment below includes the ID.

```python
container={
    "id": response.container.id,
    "skills": [{"type": "anthropic", "skill_id": "docx", "version": "latest"}],
}
```